**Q: We use custom roles, and I want only our scientists to get what Claude Science needs. Can I just edit the role they already have?**

Editing a role changes it for everyone who has it, so that works only if nobody else holds the role. Members who should use Claude Science in Claude need three things in **Organization settings > Roles**: **Chat**, **Code execution and file creation**, and **Chat and Cowork unified**.

To give these to just your scientists, create a new role and assign it to a group containing only those members. They keep their other permissions.

A new role starts with all of your organization's models. If you limit models or effort by role, set the same limits on the new role's **Models** tab.